**How do I look up a single MCP connector my organization added, if I already have its ID?**

Use the Get Connector endpoint of the Claude API: `GET /v1/organizations/connectors/{connector_id}`. It retrieves one of your organization's Connectors, meaning a remote MCP server the organization has added, by its ID. The endpoint belongs to the Connectors API, which is in beta and open to Claude Enterprise organizations only. Claude Platform (Claude Console) organizations and organizations with HIPAA readiness enabled can't use it. Send the beta header `anthropic-beta: ce-connectors-2026-09-16` with each call, because the endpoint answers `404` without it.